A museum's communications officer, Tobias, wrote "curious" at the top of his voice guide. Volunteers read it in different ways, and some exhibit blurbs came out childish.

Anthropic's Marketing plugin has a brand-review skill that documents each chosen voice attribute, meaning a trait that defines how a brand communicates, in four parts:

```
**[Attribute name]**
- **We are**: [what this means in practice]
- **We are not**: [common misinterpretation to avoid]
- **This sounds like**: [example sentence demonstrating the attribute]
- **This does NOT sound like**: [example sentence violating the attribute]
```

The "We are not" line addresses Tobias's problem directly, because it names the misreading he wants to prevent. The two example sentences then give volunteers one line that shows the attribute and one that breaks it. He would fill in the template once for "curious" and again for every other attribute he has chosen.